**Q: I'm new to the Zoom Meeting SDK on Windows and my app can't join a meeting. What should I go through first?**

The Zoom plugin's troubleshooting guide gives six checks for a failed join. Confirm that the meeting number is correct, which means 10-11 digits, and that the password is correct if the meeting requires one. Make sure that authentication succeeded before your app tried to join. Two checks concern the meeting itself: it must be currently active, meaning that the host has started it, and it must not have reached capacity. The last check is in your code. If you authenticate with a JWT token, the join must use the `SDK_UT_WITHOUT_LOGIN` user type.